**Enforcing gateway sign-in for Claude Code on Windows PCs**

Gateway sign-in for Claude Code on Windows only activates from a machine-level location, so a per-user registry entry in `HKEY_CURRENT_USER` will not enable it. Administrators connecting PCs to Claude for Government, where Claude Code is in early access, choose one of two places for the managed settings they deploy. The JSON can sit on disk as `C:\Program Files\ClaudeCode\managed-settings.json`. It can also travel as machine policy, with the entire JSON document stored in one `REG_SZ` value called `Settings` beneath `HKLM\SOFTWARE\Policies\ClaudeCode`.